Claude Opus 5.5 lost very different amounts of score when Anthropic dropped it from `medium` to `low` effort. DRACO fell 13.3 points with the typical task taking 84% less time, HLE fell 3.4 points with 30% less time, and an internal set of physics problems fell 14.0 points with 47% less time. On an internal defect-search benchmark the loss was 34 points, for about a fifth of the cost. On that same benchmark, Claude Fable 5.2 scored 4.3 points lower at `low` than at `high`, for 37% less.